# Sequence: From Connector Check to Risk Memo in `/cold-start-interview`

`/cold-start-interview` is the skill that sets up the litigation-legal plugin (GitHub repository anthropics/claude-for-legal). For an in-house user, this stretch of the interview proceeds in the order below.

**1. Connectors are checked.** Claude is told to look at what is really connected and not only at what is configured. A listing in `.mcp.json` makes a connector "available"; only an actual response makes it "connected". The skill says that mixing these up destroys trust.

**2. Early sections are written.** Right after the opening, the plugin config receives `## Role`, `## Who's using this` and `## Available integrations`, plus `## Outputs` with the work-product header rule per the CLAUDE.md template.

**3. Pillar 0 builds the company profile.** When another `-legal` plugin already holds a populated `## Company profile` block, the instruction is to copy it rather than re-enter it. The profile covers the org or legal entity; industry; whether it is public, private or a subsidiary; regulated status; core jurisdictions; headcount and legal team size; key internal contacts (GC, CFO, HR lead, Comms, CISO, Board lit/audit chair) and when to loop each in; and the counsel's own name and reporting line.

**4. Pillar 1 calibrates risk.** If the user shares no risk-calibration document, six topics follow: risk appetite, severity × likelihood, materiality thresholds, settlement authority, plain-English escalation and insurance profile.

**5. Insurance closes the questions.** This last topic records the lines in force, namely D&O (directors and officers), EPL (employment practices liability), Cyber and GL/E&O (general liability, errors and omissions), along with carriers, limits, retentions and tendering protocol.

**6. A memo is offered.** A user who didn't upload a risk-calibration memo is asked whether they want the risk calibration and authority ladder written up as a standalone memo to share and maintain.